The Omitly plugin for Claude, a set of free PDF tools in the Claude marketplace, runs on the user's computer. Its marketplace listing marks the Omitly component "Runs on your computer" and makes a direct claim about where files stay: "Your PDFs never leave your machine." The plugin's tools, which find sensitive content, check redacted PDFs and merge, split, extract and edit pages, are described there as on-device.